**`claude_code.skill_activated`**

`claude_code.skill_activated` is an OpenTelemetry event emitted by Claude Code. Version 2.1.126 (May 1, 2026) changed it in two ways. The event began firing for slash commands that the user types, and it gained a new attribute named `invocation_trigger`. That attribute carries one of three values: `"user-slash"`, `"claude-proactive"` or `"nested-skill"`.